**Quick one: does `add_results` in the Python async tools sample cope with anything besides tool results in the final message?**

It doesn't. In Anthropic's sample Python loop for async tools on the Claude Messages API, `add_results` is the function that puts tool results into `messages`. It expects only results in the last message, and it rebuilds that message. The assumption holds because the program sends one user message, at the start:

```python
messages: list[MessageParam] = [{"role": "user", "content": "Run the tests of the api package and tell me what failed."}]
```

Accepting further input from the user is something the program leaves out. If you add it, store the user's text apart from the results and have `add_results` build each `user` message.